Getting all of one's context out of another AI provider in a single chat is the job of a ready-made prompt. Anthropic wrote the text specifically for that goal, and a user can paste it into a conversation with any AI provider. This provided prompt is the starting point for importing memory into Claude, as set out at claude.com/import-memory.